Three short tests help check a Zoom Video SDK iOS integration before deep debugging. The first is one successful end-to-end run of token issuance and the join flow. The second confirms that publish-subscribe operations for audio and video finish with the callbacks expected of them. The third is a leave followed by a rejoin that leaks no listener or stream state. The Video SDK iOS 5-Minute Preflight Runbook, in the partner-built Zoom plugin of Anthropic's knowledge-work-plugins repository, calls these its quick probes.